Claude Desktop's in-app blocklist and allowlist for desktop extensions (packaged local Model Context Protocol servers) do not have the final say. Enterprise policy controls applied at the user-machine level override both. For the allowlist to populate the registry of available extensions, two policy values cannot be "false". An administrator who plans to rely on an in-app control should therefore check `isDesktopExtensionEnabled` and `isDesktopExtensionDirectoryEnabled`.